**The MUG-9 follow-up in Anthropic's inventory example**

The MUG-9 follow-up is the second turn of Anthropic's Claude API inventory agent, which runs on `claude-opus-5-6` with adaptive thinking. The user asks, "How about MUG-9? Can both share one order?" In the illustrated output, Claude calls `get_record`, the agent's lookup tool, a single time, for MUG-9. It learns of 300 units selling at 30 a week from supplier SUP-2, joins that with the SUP-2 record fetched a turn earlier, and answers that both products can share an order. The records are made up.